The answer to show a user once a tool has run, such as packing advice based on a forecast, sits in a `text` block within `content`. Around it are `id`, `role: "assistant"`, `model` and token counts under `usage`. With `stop_reason` equal to `"end_turn"`, this is the closing response of a Claude Messages API tool loop, here from `claude-opus-5-6`.

```json
{
  "id": "msg_018gCsTGsXkYJVqYPxTgDHBU",
  "role": "assistant",
  "content": [{ "type": "text", "text": "Bring a windbreaker, sunglasses, and water." }],
  "model": "claude-opus-5-6",
  "stop_reason": "end_turn",
  "usage": { "input_tokens": 720, "output_tokens": 41 }
}
```